`token_lifetime_seconds` is the token lifetime setting in Workload Identity Federation, the Claude Platform feature that exchanges an identity provider's JWT for a short-lived Anthropic access token. It takes an integer number of seconds, with `60` (1 minute) as the minimum and `86400` (24 hours) as the maximum. The default is `3600`. Anthropic rejects any value outside that range at request time, so `30` or `90000` would fail.